**Keeping a house style guide out of the editor's reach**

A crossword publisher's clue-checking agent consults a stored set of house rules that every session shares. The developer has been adding capitalized pleas to the system prompt asking that the rules be left untouched, and wants something firmer.

In Claude Managed Agents (beta), the rules sit in a memory store, and the store can be attached to the session with `access: "read_only"`. On a self-hosted environment, the SDK helper `EnvironmentWorker` then places that store's local directory in `read_only_roots` (TypeScript: `readOnlyRoots`; Go: `ReadOnlyRoots`). The `write` and `edit` tools refuse any path under such a directory. The worker also adds the directory to `allowed_roots`, so the file tools can still reach the rules.

This protection has a limit. It is a guardrail for the file tools and not a sandbox, and `bash` is not constrained by it.